To find out when a Claude Tag routine (scheduled work that Claude does in a Slack channel) last ran, what its status is, or what schedule it follows, open the channel's Configure page on claude.ai and go to the **Scheduled tasks** tab. A different question, which connections and allowed domains apply to the channel, is answered on the same page. Those two lists are view-only for members there, and they appear on the **Tools and access** tab.